After adding or removing an MCP connector, a legal-builder-hub user may want the recorded list of integrations refreshed without going through the interview again. There is a narrow mode for that: it repeats just Part 0's check of which integrations are available, rewrites the `## Available integrations` table in `~/.claude/plugins/config/claude-for-legal/legal-builder-hub/CLAUDE.md`, and leaves the role and practice profile untouched. In anthropics/claude-for-legal this mode is reached by running `/cold-start-interview` with `--check-integrations`.